**We'd like to use our department names as Claude project tag values, and some have commas, spaces and even emoji. What characters does the Admin API accept?**

Commas and spaces are fine. In the Claude Admin API's project tags beta, a value must be 1–256 characters long, so `Sales, North America` is valid.

A value is not allowed to:

* Start or end with whitespace.
* Start with `anthropic:`, in any mix of upper and lower case.
* Contain tabs, line breaks or other control characters.
* Contain invisible characters, such as zero-width spaces.

Check your emoji closely, because the joiners inside combined emoji count as invisible characters, and a value that contains them breaks the rules.